**If I disable Computer access, that blocks Claude Desktop and Claude Code remote control from touching the user's machine, right?**

No, neither one is affected. In custom roles on Claude Enterprise plans, Computer access lets members reach their computer's files, apps, and browser from scheduled tasks, Claude on the web, or Claude Mobile. It also covers chats in the new unified Claude experience (chat and Cowork combined) that connect to a user's computer.

Sessions run from Claude Desktop on that same computer fall outside the capability. Claude Code remote control, which lets users control Claude Code sessions running on their own computer from claude.ai/code or Claude Mobile, is a separate capability with its own toggle.